**Q: The Opus entry in `/model` used to say "(1M context)" and now it doesn't. Did Claude Code shrink my context window?**

No, only the label changed. Claude Code 2.1.283 (September 25, 2026) dropped the text "(1M context)" from two places: the Opus row in the `/model` picker and the Default model's name. The text was removed where Opus already has a 1M context window, and the window itself was left unchanged.

The context window is the amount of text, measured in tokens, that the model can work with at once. If your Opus row lost the suffix with this update, you have the same 1M window that you had before.